**The `data` envelope in the Asana REST API**

The `data` envelope is the JSON wrapper that the Asana REST API puts around payloads. Reads return the first shape below, writes send the second and get their result back under `data`, and errors return the third with no `data` key:

```
{"data": ...}
{"data": {...}}
{"errors": [{"message","help","phrase"}]}
```

The asana-api skill in Anthropic's claude-tag-plugins repository tells callers always to read `.data` or check `.errors`, and never to read the top level.